**Improving categorization accuracy in audit prep**

More accurate sorting of audit documents can come from a file that a team may already own. If a control matrix, audit checklist, or framework mapping exists, it belongs in the same folder as the policies, contracts, and evidence being organized. Claude Cowork in the Claude desktop app then draws on that existing file to categorize the documents with greater accuracy.